**Working with a claude.ai Project's docs from an agent session**

When a claude.ai Project is attached to a session, an agent can fetch its metadata and doc list, read a single doc, search its knowledge base, create or replace a doc, and delete one. In the TypeScript Agent SDK all five operations go through one tool, `Projects`. The operation is chosen by `method`, the only required field of `ProjectsInput`; reading and deleting identify the doc with `path`.

```typescript
method:
  | "project_info"
  | "project_read"
  | "project_search"
  | "project_write"
  | "project_delete";
```